**Claude Tag API for bundles**

The Claude Tag API gives an organization's own systems control over Claude Tag bundles. A bundle holds what Claude needs for its work, such as credentials and allowed or blocked domains. Through the API, a system can create a bundle, fill it, and attach it to a Slack channel. An approval workflow can use the API to give a team's channel its tools, and a secrets manager can use it to rotate a credential. The API is in beta and is available to organizations on a Claude Enterprise plan.